**Matching a change to the term it moves**

The wall-clock time of a task on the Claude API decomposes approximately as

> task time = calls × time to first token + output tokens ÷ output speed + everything else

Time to first token is how long after a request the response starts. "Everything else" is what happens outside the model, such as tool execution, the network, queues and rate-limit retries. The equation is first-order, so it suggests an order of work and measurement gives the verdict. Three common starting points can be read against it.

*A named idea.* A developer who wants to try caching or a smaller model should establish whether the idea fits the code that calls the API and what it can break. The idea should then be compared with where the time is actually spent. Caching reduces the part of the prompt that has to be read uncached before the first token. If an agent spends most of its task waiting on tools, that time lies beyond caching's reach, and a different lever that reaches it is needed.

*A numeric goal.* "p90 under 10 s" fixes both the metric and the percentile, here the 90th. The changes that move that metric come first, and each result is stated as meeting the goal or falling short. Such a statement is possible only when enough tasks were timed to show that percentile, so the size of the data is checked at the start.

*A "what's left?" question.* When an application already streams and caches, the features in place are verified before anything new is listed. The code or the logs should show them working, and for prompt caching a count of cache reads above zero is one such sign. The remaining changes that fit follow, with any paid lever last and marked as costing more.